How can an author tell whether a dependency will be present when an Agent Skill, a bundle of instructions and scripts for Claude, runs on the Claude API? Adding it later is not an option, because the Claude API allows no package installation while the Skill executes. Either the package is pre-installed or the Skill has to work without it. The place to look it up is the code execution tool documentation, which lists the available packages.